**A colleague says our habit of rewriting old turns is harmless because Claude has never rejected a request. I can't argue with months of clean logs. Can I?**

You can. Clean logs show only that no 400 has arrived so far. Preserved thinking on the Claude API includes a prefix check that the conversation before each replayed `thinking` block is unchanged, and with `prefix_mismatch_behavior` unset that check may be merely recorded. Defaults differ by model and by surface, so a harness whose edits went unnoticed can start returning 400s later.

There are two remedies. One is to fix the edits so that sent history stays as it was. The other is to set `prefix_mismatch_behavior` explicitly, noting that `"drop_block"` needs `adaptive` thinking.